Projects added to Claude from the standalone Claude Science app start out private to the person who added them and stay that way until that person shares them. Team and Enterprise plans carry a caveat: the projects are stored in the organization's account, and the organization may be able to access them, for example through data exports.